**I figured Zoom Commerce invoices and billing PDFs each need their own scope. True?**

No, a single scope covers them. The Zoom plugin's granular OAuth scopes reference, in Anthropic's knowledge-work-plugins repository, lists three Zoom Commerce billing endpoints, and all three map to `zoom_commerce:read:billing_documents:admin`. One endpoint gets the PDF document for a billing document ID. Another gets all billing documents for a distributor or a reseller. The third returns detailed information about a specific invoice for a distributor or a reseller.